**`SELF_HOSTED_AGENT_PROXY_SECRETS_FILE`**

The `SELF_HOSTED_AGENT_PROXY_SECRETS_FILE` environment variable gives Claude Code's self-hosted Agent Proxy the path of its secrets file, a YAML file on the proxy's machine whose entries secret references name. On a Linux VM, set it in a systemd drop-in file:

```ini
[Service]
Environment=SELF_HOSTED_AGENT_PROXY_SECRETS_FILE=/etc/agent-proxy/secrets.yaml
```

Make the file mode 640 and owned `root:agent-proxy` on a VM. The proxy's account can then read the file but can't change it.